**Q: I'm writing a host on the Claude Agent SDK for TypeScript and want to show the UI that an MCP Apps tool ships with. How do I locate it and load it?**

Version 0.3.280 added both pieces. The tool entries that `mcpServerStatus()` returns gained `_meta`, which carries a tool's MCP Apps `ui` metadata so a host can find its `ui://` resource. The same release added `readMcpResource()`, which reads an MCP Apps `ui://` resource from an MCP server that Claude Code connected. Get the resource's address from the tool's `_meta`, then read it with `readMcpResource()`. That function was released as alpha.